Five to ten metrics that matter are worth more in a peer comparison than twenty that don't, and which ones matter depends on the question at hand. A valuation analysis and an efficiency analysis are different exercises, so their metrics are chosen separately. This is the position of comps-analysis, the skill in Anthropic's financial-services GitHub repository that teaches Claude comparable company analysis, where it appears under the principles "Less is more" and "Choose metrics for your question".